**Job descriptions for an agent team**

Defining agents for a Claude Managed Agents (beta) multiagent session resembles writing job postings. Each specialist is its own agent, with a model, a narrow `system` prompt and only the tools the role needs, and the lead lists it by ID in its roster next to `{"type": "self"}`. A new role is justified when a sub-task needs a different skill.

*Role: Web researcher (`claude-haiku-5-5`).*
Advertised as: "Fast, low-cost, read-only researcher. Give it one well-scoped question; it searches, reads, and reports findings with sources." This text is the agent's `description`.
Duties: answer exactly the question given, and report concisely, attaching a source URL or file path to every claim.
Equipment: `agent_toolset_20260401` disabled by default, with `read`, `glob`, `grep`, `web_fetch` and `web_search` turned on. Nothing else is available, so the role is read-only.

*Role: Concurrency reviewer (`claude-sonnet-5-6`).*
Duties: review only the files it is pointed at and report findings with file:line evidence.
Equipment: `read`, `glob` and `grep`.

*Role: Test writer (`claude-sonnet-5-6`).*
Duties: write and run focused tests for the behavior it is given, leaving non-test code unedited. It receives a self-contained brief from the lead.
Equipment: the toolset enabled by default, with `web_fetch` and `web_search` turned off.

*Role: Engineering lead (`claude-opus-5-6`).*
Duties: make the code change personally and send out the review and test briefs. When reports arrive, merge duplicate findings and test each one against the actual code rather than forwarding it. The fix and the summary are the lead's to produce.

The researcher belongs on a research lead's roster, while the reviewer and test writer serve the engineering lead. In the Python SDK, every role is one `client.beta.agents.create` call.